Boltz is a plugin listed in the Claude plugin marketplace on claude.com. Its listing describes it in one sentence: "Predict structures, screen molecules and proteins, and design binders with Boltz from Claude Code." That description names three kinds of work, which are structure prediction, screening of molecules and proteins, and binder design. All three are carried out with Boltz, and Claude Code is the place from which the user runs them.